**Finding the command behind a rejected Claude Code tool call**

*Q: Our dashboard shows `tool_decision` events with `decision` of `"reject"`, but I can't tell what Claude actually tried to run. How do I get that?*

Enable tool details before starting Claude Code:

```bash
export OTEL_LOG_TOOL_DETAILS=1
```

The `claude_code.tool_decision` OpenTelemetry event then includes `tool_parameters`, a JSON string of tool-specific parameters, and that is where the rejected command appears. It follows the shape used on the tool result event but leaves out fields known only after execution, such as `git_commit_id`.

Be careful when comparing the two events for an accepted call. If the permission decision rewrote the tool input through `updatedInput`, the values here can differ from those on `tool_result`.